**The `settings.read` hook in a Claude Code mod**

`settings.read` is an event that a Claude Code mod can handle with a hook, a JavaScript function registered through `on(eventName, handler)`. The hook can change the settings that Claude Code or a mod reads, or it can refuse the request for them. One exception applies on a Team or Enterprise login or a managed machine: there, Claude Code's built-in guard can skip this hook when it belongs to a mod you install or load with `--plugin-dir`.

```javascript
on('settings.read', async ($, e, next) => {
  return next(e)
})
```